One hour is the default ceiling on how long the JWT that authenticates a Claude Platform OAuth (beta) app may live: the gap from `iat`, its issue time, to `exp`, its expiry, cannot exceed the issuer's maximum lifetime. That JWT must also name its issuer in `iss`, using the exact URL registered through Workload Identity Federation, and its audience in `aud`. The back end's subject goes in `sub`, which has to fit the app's subject pattern when the settings define one. Together, these five claims are what a client assertion must contain.